**Q: I assumed that if I set `betas` on `anthropic_beta_environments`, my list replaces whatever beta header the provider would send, so I'd need to add the Managed Agents value myself. True?**

No, the argument adds values and replaces nothing. The `anthropic_beta_environments` data source in the Anthropic Terraform provider (public beta) always sends `managed-agents-2026-04-01` in the `anthropic-beta` header, whether or not you set `betas`. The optional `betas` argument, a List of String, supplies further values for that header. They are sent in addition to `managed-agents-2026-04-01` and in addition to the `betas` set on the provider itself. The header can therefore draw on three places: the value that is always sent, the provider's `betas`, and the data source's `betas`.